**Pane scroll actions in the `AbovePrompt` context**

Claude Code's `AbovePrompt` keybinding context, active when the band above the prompt or a button in it has focus, binds six keys to the pane scroll actions. Up, Down, PageUp, PageDown, Home and End run `pane:scrollUp`, `pane:scrollDown`, `pane:pageUp`, `pane:pageDown`, `pane:top` and `pane:bottom`. To change one of those keys for the band, bind the scroll action in an `AbovePrompt` block of `keybindings.json`:

```json
{
  "bindings": [
    { "context": "AbovePrompt", "bindings": { "k": "pane:scrollUp" } }
  ]
}
```